"Do we have to write our own retry logic in each language?" asks an engineer at a parcel-locker company. The kiosk service is in Rust, the operations site is in Ruby, and both will call Claude to explain pickup problems to customers.

Neither service needs that home-made layer. Anthropic publishes official client SDKs, which are general-purpose Messages API clients, in eight languages: Python, TypeScript, C#, Go, Java, PHP, Ruby and Rust. Every one of them offers idiomatic interfaces and type safety, and has built-in support for streaming, retries, error handling and OpenTelemetry tracing. The operations site adopts the Ruby SDK and the kiosk service adopts the Rust SDK. One caveat goes into the engineer's plan: the Rust SDK is in beta, the only one of the eight with that label.